**Two outcomes from one call**

Granting a member more spend after they asked for it should accomplish two things in a Claude Enterprise organization: the member's individual cap (the per-user override) goes up, and their increase request stops being pending. Writing the cap through `POST /v1/organizations/spend_limits` achieves only the first. To get both at once, send the request's ID and the new cap to the Spend Limits API endpoint `POST /v1/organizations/spend_limit_increase_requests/{id}/approve`, using an Enterprise Admin API key that has the `write:spend_limits` scope.